A developer writing a documentation-sync tool keeps second-guessing her spelling: the repository token has underscores in one call and capital letters in another. Both are right. In the vault and repository calls of the Claude Managed Agents (beta) PHP SDK, named arguments are camelCase: `vaultID`, `displayName`, `sessionID`, `authorizationToken`. Keys inside plain arrays such as `auth` and `resources` are snake_case: `mcp_server_url`, `access_token`, `mount_path`, `authorization_token`. The GitHub token shows the contrast, first as an array key when mounting a repository and then as a named argument when rotating it:

```php
$resources = [[
    'type' => 'github_repository',
    'url' => 'https://github.com/org/repo',
    'mount_path' => '/workspace/repo',
    'authorization_token' => 'ghp_your_github_token',
]];

$client->beta->sessions->resources->update(
    $repoResourceId,
    sessionID: $session->id,
    authorizationToken: 'ghp_your_new_github_token',
);
```

Calls on vaults, which store MCP server credentials, follow the same split: `vaultID:` is an argument, while `'access_token'` is a key in `auth`.